# Troubleshooting: a command ran again in a Claude Desktop SSH remote session while nobody was at the device

**Symptom.** A user left Claude Desktop open with an SSH remote session running a database migration. The Claude Code engine on the host ended partway through. Later the user finds that Claude started the migration a second time, with no approval prompt.

**Cause.** When the engine ends during a turn (Claude's work until it finishes responding), Claude Desktop can start a new engine and tell Claude to continue, with no one present. While the app stays open, for example during a host restart, version 2.42304.0 or later can do this until it reaches three continues or 24 hours, and it makes no check for commands left running by the old engine.

A command that was cut off, such as a migration or a delete, may be half done. It may also still be running somewhere Claude Desktop can't see. Claude can start it again.

**Why no prompt appeared.** The session's permission mode carries over to the continued turn, to the extent that the managed configuration still allows it. Auto mode and bypass permissions mode let Claude run commands and call tools without asking.

**If no turn was open.** With the app open, Claude Desktop 19.28495.1 or later can also start a fresh engine and tell Claude to continue when one of Claude's background agents was running as the engine ended. The limits are the same: no search for leftover commands, and a stop after three continues or 24 hours. This happens at most once between two of the user's messages.

**What to change.** An administrator uses the `disableBypassPermissionsMode` and `autoModeEnabled` keys to limit what Claude can run without asking.